**Q: My parser crashed on a Claude API tunnel object because `display_name` was null. Surely that field is always a string?**

It can be either a string or null. In the `BetaTunnel` object that the Tunnels API returns for an MCP tunnel, `display_name` is the human-readable name, 1 to 255 characters long. It is null in two cases: when the name is unset, and when it is withheld. A null value therefore doesn't prove that nobody named the tunnel.

Unset names are normal, since `display_name` is optional in `POST /v1/tunnels`. Handle null in your code, and use the `id` (prefixed with `tnl_`) when you need a unique identifier. The API is in research preview and requires `anthropic-beta: mcp-tunnels-2026-06-22`.